**I'm new to this HANA system and want Claude to help me find my way around. With the SAP HANA CLI plugin, can it only tell me object names, or can it look inside them too?**

It can do both, through two separate categories of tools. Schema exploration in the SAP HANA CLI plugin for Claude Code lists what exists: tables, views, procedures, functions and schemas. Object inspection goes a level deeper and examines columns, view definitions and procedure parameters. A sensible way in is to start with a request such as "What tables exist in my HANA database?" and then have Claude inspect the columns of a table or the definition of a view that you want to understand.